Inside a property manager's tenant help desk, every message passes through two Claude API calls: one sorts it into a category, and one drafts a reply with the full building handbook attached. Both calls use the same model, and the monthly API credits from the developer's Claude Ultra plan are shrinking faster than planned.

Claude Platform offers two ways to cut that consumption. The first is prompt caching, intended for context that repeats from one request to the next. The handbook is that kind of context, so the developer applies prompt caching to it. The second is choosing a model that fits each task. Model choice is one of the main drivers of monthly cost, so sorting and drafting deserve separate decisions. The Cost page in the Claude Console (`platform.claude.com/spending/cost`) shows whether the changes lowered spend.